The README of Anthropic's Code Review Plugin recommends the `/code-review` command for all pull requests with meaningful changes, for those touching critical code paths, for those from multiple contributors and for those where guideline compliance matters. It advises against using the command for urgent hotfixes that require an immediate merge. Closed, draft, trivial automated and already-reviewed pull requests are also listed as unsuitable, and the command skips those automatically.